Claude Academy's inherited-spreadsheet example shows Claude extending a SaaS revenue model. Claude added Q1 2026 through Q3 2026 in columns J through L across all tabs. It preserved all 348 original formulas and cross-sheet references, kept the Legend tab and the existing cell comments, and maintained the model's color coding conventions throughout the file.